**The confirmation run for our cheaper Claude setup missed its quality gate, but the transcripts suggest a tweak that might fix it. Any reason not to go another round?**

Yes: that would be re-searching on the confirm data, a pitfall at the end of an eval-driven cost-reduction search. The run you describe is the joint confirm, the final check of the chosen configuration against its gates (the thresholds it must meet). When it fails, its results should not become the input to a new search for a variant that passes. Report honestly instead: say that the confirm failed, and present the best configuration that did pass its gates. Shipping follows a joint confirm that passes.